Each time a customer of a bicycle repair marketplace asks for a parts comparison, the draft code builds the helper from scratch: same instructions, same model, same list of tools, assembled again for every request.

Claude Managed Agents, which is in beta, separates that definition from the individual job. An agent is the bundle of model, system prompt, tools, MCP servers (connections to external tool providers) and skills. The agent is created once and then referenced by ID across sessions, a session being one running instance that performs a specific task.

For the marketplace, creation moves into a one-time setup step. The developer defines a parts-comparison agent on a supported model such as `claude-sonnet-5`, saves the agent's ID, and has the request handler start a new session that references this ID and an environment configuration.